A recipe-planning company has just had Anthropic switch on account creation for its connector listing, and the developer wants to see what a real newcomer sees. The feature is sign-up from your connector, part of signing in with Claude, a Beta Service. It shows a dialog box offering **Continue with Claude** to people who add the connector.

The check to run is a test from the public listing. The developer picks a Claude account on a Free, Pro, Max, or Ultra plan that doesn't have the connector and has no account in the recipe product. The browser must not be logged in to the product either. They add the connector from the listing, click **Continue with Claude** in Claude's dialog box, and complete the connection. The pages should match those seen earlier on the connector's test page on claude.ai.